The `/sprint-planning` skill in Anthropic's product-management plugin (repository anthropics/knowledge-work-plugins) includes a capacity table listing each person's available days, allocation in points or hours, and notes such as PTO (paid time off) or on-call, ending in a total row:

```markdown
| Person | Available Days | Allocation | Notes |
|---|---|---|---|
| [Name] | [X] of [Y] | [X] points/hours | [PTO, on-call, etc.] |
| **Total** | **[X]** | **[X] points** | |
```

The plan separately states planned capacity in points and sprint load in points as a percentage of capacity.